**Q:** I keep editing settings on our Linux SSH host, yet Claude Desktop's `main.log` line about whether conversations may be resumed still ends in `install_lacks_bedrock`. Colleagues see `preinstalled` or `credential_stays_here`. What am I missing on the host?

**A:** Your result is about the device that runs Claude Desktop, not the host. For Linux and macOS hosts, these endings of the `[SSH] Whether conversations on <host> may be resumed here:` line mean:

* `install_lacks_bedrock`: the device isn't configured to send requests straight to Amazon Bedrock.
* `preinstalled`: `sshHostProgramsPreinstalled` is turned on for the device.
* `credential_stays_here`: the credential kind doesn't work on a remote host, and no launcher is named in the host's managed settings.